Error handling that looks only for failing HTTP status codes will miss declined requests on Claude Fable 5.2. When the model's safety classifiers decline a request, the API answers with HTTP 200, the normal success status. The signal is in the response body, where `stop_reason` is set to `"refusal"`. The same response includes a `stop_details` object, which identifies the policy area that triggered the decline.